**`workspaces.members.retrieve`, `update` and `remove` (Anthropic Python SDK, beta)**

These three methods of `client.beta.organization.workspaces.members` act on a single workspace member at /v1/organizations/workspaces/{workspace_id}/members/{user_id}. `retrieve(user_id, *, workspace_id)` sends GET, `update(user_id, *, workspace_id, **params)` sends POST, and `remove(user_id, *, workspace_id)` sends DELETE. The first two return `BetaWorkspaceMember`, while `remove` returns `MemberRemoveResponse`. All are part of the SDK's beta namespace.

```python
# client: an SDK client; params: request parameters
members = client.beta.organization.workspaces.members
members.retrieve(user_id, workspace_id=workspace_id)
members.update(user_id, workspace_id=workspace_id, **params)
members.remove(user_id, workspace_id=workspace_id)
```